**The customer linked successfully, so billing them will work, right?**

*A customer finished the approval flow for our OAuth app. I assumed that proves we can charge their Claude organization through Linked billing.*

That assumption fails for one group. In Linked billing (the Claude Platform OAuth beta in which customers pay for Claude API requests from your product), an organization billed through a cloud marketplace such as AWS, Google Cloud, or Azure gets refused at one of two points: when it attempts to link, or on every request that you bill to it. A marketplace-billed customer can therefore finish linking and still be unbillable.

Subscription-only organizations behave differently. An organization that has nothing but a Claude subscription can't link your app in the first place.